**Two places to do coding work with Claude: terminal and cloud**

For a developer who would like Claude's coding help in the cloud instead of at a terminal prompt, no different product is required. The terminal and the cloud are both places where Claude Code, Anthropic's tool for writing, reviewing, and shipping code with Claude, can be used. Describing Claude Code as terminal-only would leave out this cloud option.